**When an OAuth token cannot sign out a highly privileged member**

Some members are out of reach for a given OAuth token: membership admins, and members whose roles grant owner, user management, or identity and access management. When such a token is used to sign one of them out of Claude, the response status is `403`. Sign Out User, the Claude API's beta endpoint for Claude Enterprise organizations (`POST /v1/organizations/users/{user_id}/sign_out`), reports the case as `cannot_sign_out_privileged_member`.